**Briefing: the anchor task, look-fors and student talk in `k12-lesson-plan-creation` math lessons**

*Scope.* Math lessons built with the `k12-lesson-plan-creation` skill (Anthropic's k12-teacher-skills repository) run Launch → Explore → Discuss → Synthesize → Exit Ticket. This briefing covers how the lesson's core content is registered and what the skill requires in Explore and Discuss.

*Registration.* The output file `lesson.json` keeps reusable content in `shared`. The key `shared.anchor_task` has two parts: `teacher`, which holds the launch script and a facilitation note, and `student`, which holds the task as the student reads it, in the second person. Beside it, `shared.subject` is `"Mathematics"`, `shared.smps` lists 2–3 SMPs (Standards for Mathematical Practice) named verbatim, and `shared.standard_code` and `shared.standard_text` carry the CCSS-M standard verbatim.

*Explore.* The plan supplies 3 or more look-fors, meaning student responses that the teacher watches for. Each one names the response, says why it matters and says what to do with it. When the anchor task admits more than one correct response or equation, one look-for has to state that explicitly, so that the teacher accepts all of them.

*Discuss.* This phase gets at least 10 minutes. The minimum holds for a short warm-up-style request too; in that case the skill tells Claude to shrink the other phases and leave Discuss alone. The phase must contain at least one named student-to-student talk move, such as Think-Pair-Share, Turn-and-Talk, partner compare or agree/disagree. It also needs discourse prompts that are specific, because the skill rules out generic ones.